**Q: Claude Duet has to ask before it pays for something or sends a message as me, correct?**

Correct. According to Anthropic, Claude Duet asks you before sensitive operations, and the examples it gives are sending messages and paying. Claude Duet is Anthropic's proactive agent, in research preview, and it keeps working while you are away, so these approvals are points where it waits for your ok. You also have visibility between approvals: you can see what Claude Duet has already done for you and what it is doing now, and you can steer it.